No Claude Enterprise member is left on an older model when a launch changes the default, because the sticky model automatically moves to the new default. Admins can also have conversations open on the defaults every time in Claude Science, Claude Design, Claude for Microsoft 365, Claude Code, Claude Cowork, and chat. The control appears in Organization settings > Models, and in the role editor for roles with their own default model, as "Always start with the default model and effort level."